**A tour of the `managed-agents` folders in `anthropics/claude-quickstarts`**

Four folders in the `anthropics/claude-quickstarts` GitHub repository are useful after a first experiment with Claude Managed Agents, which is a beta feature. Three hold complete, runnable chat applications, and one demonstrates a way to answer questions from documents.

| Folder | What it contains | How conversations relate to sessions |
| --- | --- | --- |
| `managed-agents/chat-sdk` | Research analyst on Vercel's Chat SDK | One persistent session per conversation |
| `managed-agents/assistant-ui` | Spreadsheet analyst on assistant-ui | Sessions are the thread list |
| `managed-agents/copilot-kit-ag-ui` | Personal finance assistant on CopilotKit with AG-UI | The AG-UI adapter maps each chat thread to a managed session |

A session is a running agent instance within an environment, and the right-hand column shows that all three apps anchor their conversations to it, each in its own framework's terms.

The chat apps also share a structure. On the server side, a managed session runs the agent loop, keeps the transcript, executes tools in a sandbox and streams events. The chat framework draws the chat surface and renders those events for the user. A developer building a complete chat application can copy this two-part split from whichever folder matches the preferred framework.

The fourth folder, `managed-agents/knowledge-wiki`, addresses a situation in which people ask many questions about the same body of documents. It distills the corpus once into a knowledge wiki, then answers the repeated questions from that wiki at a fraction of the cost.